`citations.kind` records which kind a citation is in the database of the Claude for Healthcare contracts skill. Exact citations are verified against `documents.content` at insert time by schema triggers, and citations are immutable after insert, so the README says a fabricated verbatim quote structurally cannot exist. The narrow exception is `judged` citations, used for non-contiguous evidence such as table cells. These are model-attested with a recorded audit reference rather than substring-verified.